**I need the exact identifiers of the documentation tools in the Checkout.com plugin for Claude. What are they?**

The Checkout.com MCP, the tool set offered through the Checkout.com plugin in the Claude marketplace, lists eight developer documentation tools:

```
developer-documentation___api_search
developer-documentation___docs_fetch
developer-documentation___docs_search
developer-documentation___get_operation
developer-documentation___get_schema
developer-documentation___guide
developer-documentation___list_operations
developer-documentation___support_search
```

Each one starts with the prefix `developer-documentation___`. They account for eight of the plugin's 12 listed tools, and the remaining four carry the prefix `payment-actions___`. The Guide tool, `developer-documentation___guide`, is the one that an AI agent can use to help choose an integration path for a given use case and tech stack.